**Q: Is it true TAMKO used Claude in product development as well, and not only on the plant floor?**

It is. TAMKO Building Products uses Claude as a thought partner in R&D, one of the four business levers it chose for AI. CEO David Humphreys gave Anthropic the example of HailGuard, which he described as TAMKO's newest shingle. In developing it, he said, the team considered two and a half times as many raw materials as it did for the product HailGuard replaces. The team also tested 50 percent more formulations and cut the development cycle in half. These figures are Humphreys's own account of the project.